**Q: What goes in a table entry in Anthropic's reference-doc template for analytics skills? And what about Gotchas and Cross-References?**

Anthropic's "[Domain] Tables" template, published June 3, 2026, gives every governed table one short section under Key Tables. That entry records the grain (what one row represents), the scope and exclusions, and usage notes:

```
### [table_name]
- **Grain**: [...] · **Scope/exclusions**: [...]
- **Usage**: [when to use it, when NOT to, join keys, required filters]
```

Usage therefore covers both when a table fits and when it doesn't, along with join keys and required filters. Gotchas lists "the wrong-answer modes a senior analyst would warn you about." Cross-References points to the neighboring domain docs that own adjacent questions.